**Telling a finished agent from a capped one**

A budgeted Claude Managed Agents session can end its turn because the agent completed the work or because spending hit the cap before that. Code that needs to tell the two apart streams events until the session goes idle and checks the stop reason, which is `end_turn` in the first case and `budget_reached` in the second. This Python example uses the beta API and an existing `session`:

```python
with client.beta.sessions.events.stream(
    session.id, betas=["managed-agents-2026-04-01"]
) as stream:
    for ev in stream:
        if ev.type == "session.status_idle":
            if ev.stop_reason.type == "budget_reached":
                print("cap fired first")
            elif ev.stop_reason.type == "end_turn":
                print("agent finished")
            break
```

The event to wait for is `session.status_idle`.